A marathon-training coach app on Claude Fable 5.1 shortens months-long chats with several cleanup rules. The Claude API's preserved-thinking diagnosis, which explains why a replayed `thinking` block failed verification, reports only pattern `unknown` with kind `blocks_replaced`.

`unknown` with `blocks_removed` or `blocks_replaced` covers a shortening of the history that the API does not name more specifically, or several edits at once. The attribution lines from the diff script `prefix_diff.py` identify it: `messages[i..j] removed` or `replaced by 1 message(s)`.

The truncation or compaction fix applies. The choices are:

- server-side compaction or context editing
- simple compaction: a summary plus the new turn, nothing older
- keeping recent turns while sending `drop_block`, or stripping their thinking as a deterministic, recorded decision, never mid tool-round
- on-demand compaction under the `compact-2026-09-04` beta